Claude Opus 5, Claude Opus 4.8, Claude Opus 4.7, Claude Opus 4.6 and Claude Opus 4.5 have the same Claude API price list. In USD per million tokens (MTok), base input costs $5 and output costs $25. Writing a prompt prefix to the 5-minute prompt cache costs $6.25 / MTok, writing to the 1-hour cache costs $10 / MTok, and cache hits and refreshes, meaning reads from the cache, cost $0.50 / MTok.